Fastest, everyday tasks, complex projects, most capable: each label belongs to one current model on Claude Platform. In that order, the models are Claude Haiku 5.5, Claude Sonnet 5.6, Claude Opus 5.6 and Claude Fable 5.2. Tool use, multilingual capabilities, text output, and text and image input are common to the whole group. Their API model IDs, in the same order, are `claude-haiku-5-5`, `claude-sonnet-5-6`, `claude-opus-5-6` and `claude-fable-5-2`.